**Apple Foundation Models and OpenAI SDK compatibility**

Apple Foundation Models, among the Claude Messages API features, is a Swift package that makes Claude available as a language model in Apple's Foundation Models framework. OpenAI SDK compatibility serves a different audience. It is a compatibility layer through which the OpenAI SDK can call the Claude API, and it is meant for testing and comparing models.